**An accepted risk on one of our automatic controls is past its end date, and an admin also changed the setting. The Compliance API Security posture response says `setting_changed`. Why not `review_due`?**

The response gives a single `state`, and when several reasons apply it reports the first of `check_passing`, `setting_changed` and `review_due`. Your setting change outranks the end date.

`setting_changed` means that the check fails on a value other than the one whose risk was accepted, or that the accepted risk was already recorded as ended. `check_passing`, which takes priority over both, means that the check passes and there is no risk to accept. More generally, an attestation on an automatic control is not in effect while the check reads a value different from the one it was saved on.